# Worked Example: Budgeting Words for an Initiating-Coverage Report

An analyst plans a draft under Task 5 of the initiating-coverage skill (equity-research plugin, Anthropic's anthropics/financial-services repository). She starts with the eight entries in the skill's word-count table that are not marked critical.

| Part | Minimum | Target |
|---|---|---|
| Investment Summary | 500 | 700 |
| Investment Thesis | 800 | 1,200 |
| Risk Factors | 600 | 900 |
| Company Description | 800 | 1,200 |
| Management Bios | 1,000 | 1,400 |
| Products & Services | 700 | 1,000 |
| Financial Analysis | 1,200 | 1,800 |
| Valuation Methodology | 800 | 1,200 |

The minimums add to 6,400 words and the targets to 9,400.

Next she divides the thesis. The skill wants 3-5 pillars of 200-300 words, each leading with a key statistic, quantifying financial impact and including a timeline. Four pillars of 250 words give 1,000, inside the 800-1,200 range.

For management, each of 3-4 key executives needs a 300-400 word bio, and governance structure must be covered. Three bios of 350 words total 1,050, leaving room for governance under the 1,400 target.

She then notes that "Company 101," the background block, has eight parts, and only Company Description, Management Team and Products & Services have rows in the table. Company History, Customers & Go-to-Market, Industry Overview, Competitive Landscape (5-10 key competitors) and TAM Analysis, on total addressable market, still need space.

Her 1,200-1,800 words of Historical Financial Analysis must cover revenue trends and drivers, margin evolution, cash flow, key metrics trajectory and historical context.